**Q: I keep wandering off while Claude Code works, then find it finished ages ago. Can a hook nudge me when it's sitting idle?**

Use a `Notification` hook with the matcher `idle_prompt`. A hook is a shell command that Claude Code runs at a set point in its lifecycle, and the matcher narrows it to one notification type. `idle_prompt` fires when about 60 seconds have passed since Claude finished responding and you haven't typed anything in that time. It applies to terminal sessions and background sessions. A Linux example for `~/.claude/settings.json`:

```json
{
  "hooks": {
    "Notification": [
      {
        "matcher": "idle_prompt",
        "hooks": [
          {
            "type": "command",
            "command": "notify-send 'Claude Code' 'Claude Code needs your attention'"
          }
        ]
      }
    ]
  }
}
```

Expect the alert roughly a minute after the reply ends, not instantly.